A code-repair service for online shops runs Claude Opus 5.5 at its default and wants a few more points of pass rate. The engineer's first idea is to move up to Claude Fable 5.2.

Raising effort on the current model deserves a test first. Effort is the setting that trades cost against intelligence. Anthropic measured these results on 463 problems of its SWE-bench Pro subset, whose scores aren't comparable to the public leaderboard:

| Model | Effort | Solved | Cost per solved task |
| --- | --- | --- | --- |
| Claude Opus 5.5 | `medium` (default) | 93.1% | $0.22 |
| Claude Opus 5.5 | `high` | 95.5% | $0.30 |
| Claude Opus 5.5 | `xhigh` | 96.5% | $0.75 |
| Claude Fable 5.2 | `high` | 96.3% | $1.39 |

At `xhigh`, Opus 5.5 drew level with Fable 5.2 for a little over half the cost. The engineer should try `high` and `xhigh` on real shop repairs before switching.